Within Anthropic's claude-for-legal repository, the `reg-gap-analysis` skill of the AI Governance plugin includes two targeted research checks. In builder contexts, where the company develops or provides the AI system, Claude is told to look for model-level obligations such as technical documentation, training data transparency, copyright compliance and systemic-risk testing. For prohibited-practice categories, Claude is to check any use case in the company's use case registry that might touch them and flag it as critical regardless of enforcement date.